Speeding up drug discovery and materials innovation is the purpose given, in a Claude marketplace plugin listing, for a class of models that pair machine learning with simulation grounded in physics. That listing is SandboxAQ's, and the models are its Large Quantitative Models (LQMs). In its wording, they "combine physics-based simulation with machine learning to accelerate drug discovery and materials innovation."